# Briefing: what `/pre-meeting` reads from a custodian

**Context.** The `/pre-meeting` skill in Claude for Financial Advisors treats the custodian (Schwab, for example) as the holder of a household's accounts and the legal record of their contents. Performance against a benchmark, target allocation and drift are absent from its data, because a custodian calculates nothing beyond that record. What it does offer falls into two groups.

**Shared with the portfolio platform,** and taken from whichever system the advisor names as book of record:
- Total account value, market value of securities, and cash and cash investments, per account and in total, with the as-of date of those balances
- Top holdings by market value, including any flag that a price is stale or unavailable
- Unrealized gain/loss per account and for each position with an unrealized loss
- Realized gain/loss for the review window, split into short- and long-term
- Completed deposits, withdrawals and distributions in the window, with the large ones called out

**Custodian only,** and always read when the custodian is connected:
- The household's accounts: masked account number, registration type, account title and date opened
- Scheduled money movement: recurring and upcoming transfers, with direction, amount, frequency, next date and status
- Open account alerts that need a reply or are marked urgent

**Alert filter.** An alert is read only when it is tied to one of the household's accounts. Firm-level and master-account items are excluded even when urgent. An alert that needs no reply and isn't urgent stays out of the prep doc.

**Dates.** A custodian's balances and a portfolio platform's balances can carry different as-of times. The skill calls this lag, not conflict. A difference that matches the gap between the two times is expected and is not a material conflict, and every figure is shown with its as-of date beside it.